Marek maintains a support chat for a bicycle shop. His Ruby code keeps an array of every message and uploads the whole array on each turn, so requests grow as customers keep talking. A message thread, a beta helper in the Anthropic Ruby SDK, replaces that routine. The conversation is kept on the server, and each request carries only the new messages instead of the whole history.

The switch is small, because `client.beta.messages.thread` takes what `client.beta.messages.create` takes:

```ruby
thread = client.beta.messages.thread(
  model: "claude-sonnet-5-6",
  max_tokens: 1024,
  system_: "You answer questions for a bicycle shop."
)
```

Creating the thread sends nothing. The first request goes out with the first turn, for example when Marek calls `thread.send_message({role: :user, content: "Do you fix flat tires?"})`.